**Losing cache hits after routing a turn to another model**

A conversation that has been getting cache reads on the Claude API loses them at the point where the application sends a turn to a different model string. The cached prefix built up under the first model is not available to the second one. This happens because prompt caches are kept per model, so a mid-conversation model switch acts as a reset. Any routing design that changes the `model` value between turns should account for that reset.